# True or false: Managed Agents on Google Cloud

Test yourself on four statements about Claude Managed Agents, which is in beta on Claude Models on Google Cloud (Anthropic managed).

**"A high-trust agent and a low-trust agent are isolated if each has its own workspace in our Google Cloud project."**

False. A Google Cloud IAM role covers every workspace in its project, so two workspaces in one project do not hold the workloads apart. Each trust level needs a Google Cloud project of its own.

**"Revoking an engineer's Google Cloud access shuts down the agents they launched."**

False. A running session carries on, and so does a scheduled deployment. Both are stopped with the Managed Agents steps, which begin with a `user.interrupt` event sent by itself. A scheduled agent also needs its deployment paused or archived.

**"After `user.interrupt`, there can still be work to do before the agent is fully shut down."**

True. An interrupt ends no workflow run, so if the agent has runs open, send a `user.message` that asks it to stop them. If a key might have been exposed, rotate it at the service that issued it.

**"Deleting the session is the fastest way to halt a misbehaving agent."**

False. Deletion is unavailable while a session is running, and so is archiving. Interrupt the session and wait for it to reach `idle`. Then choose between two outcomes: archiving blocks new events and preserves the history, and deleting permanently removes the record, the events, and the sandbox. Someone who wants to study what the agent did should archive first and delete once the history has served its purpose.